**Can someone give a concrete example of a "mechanism" check when optimizing a Claude prompt for cost? The term is vague to me.**

In an eval-driven cost-reduction search on a Claude-powered app, the mechanism is your stated prediction of how a change saves money. The mechanism gate passes only if that prediction shows up in the measurements. Suppose your proposal says, "this edit removes duplicate lookups." If that is true, the app should make fewer tool calls, so the tool-call count is the number to compare between the edited prompt and the incumbent prompt. A drop in that count satisfies the gate. A lower bill with no drop in tool calls does not. The edit also has to pass the other two gates: a held-out score inside the quality band, and cost lower beyond the registered margin.